Two unrelated edits land in one request for a podcast-hosting backend: update the RSS generator and rework the upload retry logic. The lead agent's helpers are a read-only reviewer and a test writer, and neither is meant to change product code. In Claude Managed Agents (beta), the coordinator of a multiagent session can spawn a copy of itself to own one independent change. Add `{"type": "self"}` beside the specialist IDs in the `subagents` roster of the `multiagent_20261001` config passed to `client.beta.agents.create` in Python:

```python
"subagents": {"type": "enabled",
              "predefined_agents": [reviewer.id, test_writer.id, {"type": "self"}],
              "inline_agents": {"type": "disabled"}}
```

The copy runs in its own thread, with a fresh context window, in the same container. The roster lists it under the coordinator's own name, so the lead's `description` should mention the use, for example "A copy can be spawned to own one independent change."